Physics problems paid the most score for speed: 14.0 points for a 47% shorter typical task. Deep research on DRACO lost nearly as much, 13.3 points, but its typical task finished in 84% less time. Humanity's Last Exam moved least on both counts, giving up 3.4 points for 30% less time. All three outcomes came from one change in Anthropic's tests of a single Claude Opus 5.5 agent on the Claude API, which was lowering the effort level from the model's default of `medium` to `low`.